`figures.csv` is the figures block written by `pulse_compute.py`, the engine of the morning-plant-pulse skill in Anthropic's Claude for Manufacturing plugin. It has one row per number, with these columns:

```
id, figure, value, unit, period, source, filter
```

A value the engine could not compute reads `not computable` and is never written as 0. The prose and every table on the Operations page quote this file. Under the skill's rules, a number that appears on the page without a row in `figures.csv` is a defect.